Soil-test results reach a vineyard-planning tool after its agent has begun drafting the planting schedule. The results were uploaded through the Files API and are held in `file`. The developer wants to attach them now and confirm what the agent has mounted.

The session resources API in Claude Managed Agents (beta, header `managed-agents-2026-04-01`) covers both steps. In the Python SDK, `add` attaches an already uploaded file to an existing session, and `list` corresponds to `GET /v1/sessions/{session_id}/resources`:

```python
resource = client.beta.sessions.resources.add(
    session.id,
    type="file",
    file_id=file.id,
)
print(resource.id)  # "sesrsc_01ABC..."

listed = client.beta.sessions.resources.list(session.id)
for entry in listed.data:
    print(entry.id, entry.type)
```

The entries are in `.data`, each with an `id` and a `type`. That `id` is also the value used to delete the resource later.